Picking a location for each input is not mandatory in Claude Managed Agents, which is in beta. Given only a type and an ID, the session puts the file in its uploads directory under a file ID, at `/mnt/session/uploads/<file_id>`. A Python `resources` entry of that kind is:

```python
resources = [
    {"type": "file", "file_id": "file_abc123"},
]
```

The field left out here is `mount_path`. Giving the upload a descriptive filename still matters, since it helps the agent tell what the file is.